**Setting an OpenTelemetry conversation ID on one Claude call in TypeScript**

*I want to tag one Claude request with a conversation ID for tracing. I figured it goes next to `model` and `messages` in the Anthropic TypeScript SDK call. Right?*

It goes in the request options, which are the second argument to `client.messages.create`. The first argument is the request body, and the conversation ID is not part of it. In the options object, set `conversationId` under `openTelemetry`:

```typescript
import Anthropic from "@anthropic-ai/sdk";

const client = new Anthropic();
const message = await client.messages.create(
  { model: "claude-opus-5-6", max_tokens: 1024, messages: [{ role: "user", content: "Hello, Claude" }] },
  { openTelemetry: { conversationId: "conv_42" } },
);
```

These request options belong to this single call, so the example assigns the OpenTelemetry conversation ID `conv_42` to this one request.